When someone who uses Claude through your platform wants to take part in an Anthropic program there, such as the Cyber Verification Program, your action is to send that end customer a link. This task sits among the paths for Claude API user profiles, the feature that lets Anthropic tell each end customer's traffic apart. The link you send leads to the Verification Portal.